When a repository's directory layout doesn't show where things live, Claude Code needs another way to orient itself before opening files. For simple cases, Anthropic says @-mentioning the files or directories Claude should reference is enough. Otherwise it recommends a short markdown file at the repo root with one line describing each top-level folder. If there are hundreds of such folders, a layered version works best: the root file covers the highest level only, and CLAUDE.md files in subdirectories load further detail on demand as Claude moves through the tree. Anthropic's May 14, 2026 article calls this a codebase map.